Webhook platforms, including Slack, Teams, Discord, Telegram and WhatsApp, require a handler to ack within seconds and post afterward. An awaited research turn does not fit that pattern, so turns on these surfaces are sent off fire-and-forget. Treating the conversation ID as the session ID works only on the web, so every new platform thread gets its own Managed Agents session and the mapping has to be kept. These porting rules apply to the Chat SDK × Claude Managed Agents quickstart, whose `skill.md` discusses them under "Two held streams".